**The SEC insider transactions data sets in the Archil EDGAR demo**

The SEC's insider transactions data sets are the first thing `seed.py` loads in the Archil EDGAR demo from anthropics/claude-quickstarts. They contain every Form 3, 4 and 5 since 2006 as quarterly tab-separated tables, 80-odd quarters at about 10 MB zipped and 100 MB unpacked each. Within a quarter, `REPORTINGOWNER.tsv` gives who filed (CIK, name, relationship, title), `SUBMISSION.tsv` gives the company, and `NONDERIV_TRANS.tsv` gives what was traded. The three join on `ACCESSION_NUMBER`, so an agent can move from a person to their companies and on to other people there.